**Independence of Claude accounts and Claude Console accounts**

A Claude account (free, Pro, Max, Team, or Enterprise) and a Claude Console account (used to access the Claude API) operate independently of each other. This stays true when both are registered with the same email address: the shared address does not turn them into one account. A person who has both holds two separate accounts, one for the plan and one for the API.